The meeting-bots guide in the partner-built Zoom plugin (GitHub repository anthropics/knowledge-work-plugins) includes scaling advice for bots, the headless applications that join Zoom meetings as participants. It states that an SDK limitation means 1 bot instance per meeting. For container deployment it recommends Kubernetes with 1 pod per bot, and for resources it recommends allocating 2-4 GB RAM and 1-2 CPU cores to each bot.